`POST /v1/organizations/plugins/{plugin_id}/installation_settings/{target}` sets who can use an organization-owned plugin in the Claude Enterprise Plugins API. The setting can apply to the whole organization or to one group. Two companion calls complete the resource:

```http
DELETE /v1/organizations/plugins/{plugin_id}/installation_settings/{target}
GET /v1/organizations/plugins/{plugin_id}/installation_settings
```

The `DELETE` removes a setting of either kind, and the `GET` reads who can use the plugin.